"Systematic Over One-Off" and "Dynamic Over Static" are the last two of seven key principles in the Intuition Pumps skill of Anthropic's bio-research plugin. The first says that high-throughput and systematic approaches often reveal more than single observations. The second says that biological systems are dynamic and asks how process can be captured rather than a snapshot.